**Using a gcloud access token to list an environment's work**

An access token printed by `gcloud`, rather than an environment key, authorizes a request for an environment's work items on Claude Models on Google Cloud (Anthropic managed). Three variables complete the address: the project, the workspace ID and the environment ID. The version and beta headers travel with the token.

```bash
curl https://claude.googleapis.com/v1/projects/$ANTHROPIC_GOOGLE_CLOUD_PROJECT/locations/global/workspaces/$ANTHROPIC_GOOGLE_CLOUD_WORKSPACE_ID/invoke/v1/environments/$ENVIRONMENT_ID/work \
    -H "Authorization: Bearer $(gcloud auth application-default print-access-token)" \
    -H 'anthropic-version: 2026-10-21' \
    -H 'anthropic-beta: managed-agents-2026-04-01'
```

The part after `/invoke` is the path of the beta List Work Items endpoint, `/v1/environments/{environment_id}/work`.